`access_type="passthrough"` marks a Claude API user profile as belonging to a customer that buys API access from you. The Python SDK code below sets it while creating the profile, then tags a request to `claude-opus-5-6` with the new profile's ID. Creating a profile isn't idempotent, so store the returned ID on your customer record and reuse it for that customer's later requests.

```python
profile = client.user_profiles.create(
    name="Example Corp",
    access_type="passthrough",
    external_user_details={"reference_id": "cust-123"},
)
message = client.messages.create(
    model="claude-opus-5-6",
    max_tokens=16000,
    messages=[{"role": "user", "content": "Hello"}],
    user_profile_id=profile.id,
)
```